Amara, a backend developer at a logistics startup, wrote a script to keep Claude Code from running a risky command. It prints one flat JSON object with `permissionDecision` set to `"deny"` at the top level. The JSON is well formed, nothing complains, and the denial never takes effect.

The problem is placement. Her script is a hook, a user-defined shell command that Claude Code runs at a specific point in its lifecycle. In a hook's JSON output, `permissionDecision` and `additionalContext` belong inside `hookSpecificOutput`. When they come back at the top level, the JSON still parses, and Claude Code ignores the misplaced fields without reporting an error.

Amara should move `permissionDecision` into `hookSpecificOutput` and compare each remaining field's placement against the hook JSON output format. Running `claude --debug` and searching the debug log for `Hook JSON output had unrecognized keys` shows which fields were ignored.